**Where do the machine hours in a Claude for Manufacturing quote come from?**

The quote-build skill derives hours per operation from a four-rung ladder described in `reference/hours-ladder.md`, which Claude reads before deriving any hour. It takes the best rung available:

1. A routing for this part and revision, cited.
2. Closed-job actuals not flagged `probable_standard`.
3. Geometry-derived hours from the confirmed estimate: the CAM path where Fusion and plant cutting data exist, and the feature path always.
4. First principles, naming what would firm the estimate up.

A routing written for another revision is superseded. Claude shows it as superseded and never prices from it.